**`InputRequests`**

`InputRequests` is a map of server-to-client requests used by Multi Round-Trip Requests (MRTR) in the Model Context Protocol (MCP) 2026-07-28 specification. Its keys are string identifiers that the server assigns. Its values are request objects, for example `ElicitRequest`, `CreateMessageRequest` or `ListRootsRequest`, written with a `method` and `params`.

```json
{
  "github_login": {
    "method": "elicitation/create",
    "params": {
      "mode": "form",
      "message": "Please provide your GitHub username",
      "requestedSchema": {
        "type": "object",
        "properties": {
          "name": { "type": "string" }
        },
        "required": ["name"]
      }
    }
  }
}
```

Here `github_login` is the server-assigned key.